**Q: It looks like the Claude for Manufacturing style file defines its dark palette twice. Am I reading that right?**

You are. The plugin's artifact style guide, `shared/artifact-style.md`, supplies the same dark values in two places. One block sits inside the `@media (prefers-color-scheme: dark)` query and uses the selector `:root:not([data-theme="light"])`. The other block uses the selector `:root[data-theme="dark"]` with no media query around it. Both redefine the color tokens, including the semantic ones. Three of the values show the structure:

```css
@media (prefers-color-scheme: dark) {
  :root:not([data-theme="light"]) {
    --ink: #E8EAEC;
    --paper: #15181B;
    --accent: #6BA8D4;
  }
}

:root[data-theme="dark"] {
  --ink: #E8EAEC;
  --paper: #15181B;
  --accent: #6BA8D4;
}
```